Darnell, a vice president of engineering at a game studio, can see how much his developers use their coding assistant. What he lacks is a link between that usage and the work that actually ships.

One of the stated learning goals of the webinar "How to control costs and show ROI for Claude Code on Google Cloud" is showing the return on a Claude Code on Google Cloud investment. The method it teaches is to connect usage data to productivity signals. The signals it names as examples are commits, pull requests and cost per commit. A commit is a saved set of code changes, and a pull request is a proposal to merge changes into a shared codebase. Cost per commit relates spending to that output. Connecting his usage data to signals like these is how the webinar would have Darnell show the return.